Scope can drift in three ways: an agent delivers less than asked, more than asked, or something different. Claude Fable 5.1 can be instructed to avoid all three by treating the request, or the approved plan, as the deliverable. Extra cleanup, unrequested documentation, and edits to unneeded files then become closing suggestions. Destructive, risky, or plainly out-of-scope steps require the user's approval, and ambiguity prompts a check-in only when the interpretations lead to materially different work. These rules come from Anthropic's "Delivering work" system prompt block.